A tutoring app for high-school chemistry has seen its Claude API bill climb for three months, and the team's theories conflict. One engineer blames long answers, another suspects the prompt cache rarely hits, and a third points at the model's thinking. They are about to pay for test runs to settle the argument.

The cheaper first move is to check whether the app already logs `response.usage`, the token accounting on each Claude API response, for every request. If it does, a representative day's worth of those logs is the sample to profile. From it the team can measure the cache hit rate, the split between input and output tokens, and spend on thinking tokens. The requests have already been made, so reading the logs costs nothing in API charges. Having this data also determines how precisely the team can quote the possible savings of each cost change.